**TypeScript or Python for a new MCP server**

Python projects use FastMCP and TypeScript projects use the TypeScript SDK: these are the two framework options offered in one guided workflow for building Model Context Protocol (MCP) servers that work with Claude. Choosing between them is the fourth of that workflow's five phases. The skill that makes the pick is `build-mcp-server`, which ships in the MCP Server Dev plugin.